December has started, and a biotech lab's developer wants one Python script that lists what each research group's claude.ai project cost in November, along with its funding code. The lab is on Claude Enterprise and keeps the code in a project tag, a key-and-value label on each project.

The Usage and Cost Analytics API's cost report handles this when grouped by project and tag (beta, header `analytics-usage-cost-2026-08-24`). With the latest SDK and an Analytics API key with the `read:analytics` scope in `ANTHROPIC_API_KEY`:

```python
import anthropic

client = anthropic.Anthropic()

rows = client.beta.organization.analytics.cost.list(
    starting_at="2026-11-01T00:00:00Z",
    ending_at="2026-12-01T00:00:00Z",
    group_by=["claude_project_id", "tags.claude_project[cost_code]"],
    limit=1000,
)
```

The lab's own tag key replaces `cost_code` wherever it appears, while `claude_project` must stay exactly as written. Another month requires changing both dates.